Cleanup scripts written for the Claude Skills API beta may delete each version and then the Agent Skill, because under `skills-2025-10-02` a Skill with any version refuses deletion with a 400 error, while removing its only version is permitted and leaves it versionless. Without the beta header, that sequence fails with a 400 error at the only remaining version, unless a replacement version is uploaded first. One call now removes the Skill along with all of its versions: `DELETE /v1/skills/{skill_id}`.